Get Project Tags can be called with curl as shown below, where `$CLAUDE_PROJECT_ID` is the project's ID and `$ANTHROPIC_API_KEY` is an organization-level Admin API key with the `read:project_tags` scope. The `anthropic-version` header is optional here, while the beta header is required. This Claude Admin API endpoint is in beta for eligible Claude Enterprise organizations.

```bash
curl https://api.anthropic.com/v1/organizations/apps/projects/$CLAUDE_PROJECT_ID/tags \
    -H 'anthropic-version: 2026-10-21' \
    -H 'anthropic-beta: ce-project-tags-2026-10-09' \
    -H "Authorization: Bearer $ANTHROPIC_API_KEY"
```